Only one GKE DNS setup lets you skip the `gke` key when installing the `cma-sandboxes` Helm chart for Claude Managed Agents (beta): kube-dns with no NodeLocal DNSCache. Confirm it by checking the **DNS provider** field in the Google Cloud console for a Standard cluster, then running the command below and finding no `node-local-dns` pods.

```bash
kubectl -n kube-system get pods
```

If the provider is Cloud DNS instead, as it is on Autopilot clusters, the cache makes no difference, and the values file needs `gke: {dns: cloudDns}`.